**Q: I assumed that when you write up a nonconformance you go quarantine parts first and work out the count afterwards. Is that how Claude for Manufacturing does it?**

No, the order is the reverse. The `ncr-writeup` skill in Anthropic's Claude for Manufacturing plugin, which writes nonconformance reports (NCRs), works in two steps that have to happen in sequence. Scope comes first, meaning the question of how many parts are actually suspect. Containment comes second, meaning locating those parts and stopping them from going further. The order is fixed because the scope decides how many parts containment has to go and find. If two parts failed a recheck but the whole run is suspect, containment has to look for the whole run.